**Can a hook rewrite what the user typed?**

Substituting different text for a user's submitted prompt isn't something the Claude Code prompt-submission hook offers. What it can do to the content is attach extra information beside the original prompt, by returning a string in the `additionalContext` field of `hookSpecificOutput`. Claude then receives the unchanged prompt together with that added context. The event with this limit is `UserPromptSubmit`.